**`stop_reason` detects refusals in single requests and in batches**

`stop_reason` is the field that reveals a Claude API refusal, and the refusal value is `refusal`. Error signals don't do this job. A declined request returns as a 200 response, and a declined request within a batch gets the result type `succeeded`. The check is therefore the same in both settings: read `stop_reason` on the ordinary response, and read it on each succeeded batch result.

```json
{ "stop_reason": "refusal" }
```